**Q: If only my primary-thread messages count as intent under `auto`, can I assume the permission check ignores everything else in the session?**

That assumption is wrong. In a Claude Managed Agents multiagent session (beta), the `auto` tool permission policy recognizes your intent only in the text of your `user.message` events and the description in a `user.define_outcome` event on the primary thread. The rule defines what counts as your intent; it does not limit what the server can read. Other text in the session remains readable by the server and can influence a permission decision. The influence can run toward allowing a call, so don't reason that text you didn't send is unable to affect whether a tool call goes through.